**Product photo plus a caption in one user turn, OpenAI SDK, Claude backend. Possible?**

Yes. Through Claude's OpenAI SDK compatibility layer, the `content` of a `user` message can be a plain string or an array of parts, and parts of type `text` and `image_url` work. Put the caption in a `text` part and the photo in an `image_url` part, whose `url` is fully supported. The image's `detail` setting is ignored, and so is the message's `name` field.

Don't extend the pattern to other media. A part of type `file` or `input_audio` makes the request fail with a 400 error. If you later need to process PDFs such as spec sheets, the native Claude API offers PDF processing.